Before any change gets built on an unfamiliar codebase, Claude Code is given context: the repo is cloned, Claude Code maps it, and a CLAUDE.md is then written to hold the team's standards. That sequence is what attendees carry out in the step called "set the context first", part of Anthropic's free 90-minute Claude Code Level 1 workshop.